Consistent API documentation can be generated in Claude Code by having a skill apply a YAML template. The skill receives an endpoint through `$ARGUMENTS`, and Claude is told to read the endpoint code, extract the path, method, parameters and request/response schemas, fill in this bundled `openapi-template.yaml` with actual values and output the completed YAML:

```yaml
paths:
  /{path}:
    {method}:
      summary: ""
      description: ""
      parameters: []
      requestBody:
        content:
          application/json:
            schema: {}
      responses:
        "200":
          description: ""
          content:
            application/json:
              schema: {}
```

The claude-automation-recommender skills reference (claude-code-setup plugin) names this example skill api-doc.